"The ground moves between incidents," says Anthropic's On-Call Kit, so it looks for change every week. A completed migration, replaced tool or renamed service may show up in the `deploys` feed or announcement channels. A capability-to-tool binding in `STACK.md` may have failed or 403'd, and a reference file's first-checks may cite a tool or query that has stopped responding. The "Standing work" canvas, which registers routines, may not match those actually in the channel; Claude corrects the registry and flags unregistered ones. The kit's `handoff` skill requires this review and calls it the Drift check.